After a company rebrand changed everyone's email domain, Oskar's Claude Desktop usage dashboard began showing each employee as two people. He is about to build a table mapping old addresses to new ones.

A stable attribute already exists. Claude Desktop and Cowork telemetry from sessions signed in through the Claude apps gateway carries `enduser.sub`. Its value is the `sub` (subject) claim that the identity provider issues for the user, and it stays the same when the user's email changes. Oskar groups his Desktop and Cowork charts by `enduser.sub` instead of `user.email`.

The attribute needs Claude Code v2.1.274 or later on the gateway server. The gateway omits it for a user whose subject exceeds 255 characters once percent-encoded, or contains a space, a character outside printable ASCII, or one of `,` `;` `=` `\` `"` `%`.